**`processMeetingRecords`**

`processMeetingRecords` is the post-meeting step in the partner-built Zoom plugin's meeting-events example (anthropics/knowledge-work-plugins). It builds an attendance report from the meeting's stored state, logs it as JSON, and then deletes that in-memory state. A participant with no recorded leave time is given the meeting's end time.

```javascript
const attendanceReport = {
  meeting_id: meetingId,
  topic: state.topic,
  duration_minutes: state.duration,
  total_participants: state.participants.length,
  participants: state.participants.map(p => ({
    name: p.user_name,
    email: p.email,
    joined: p.join_time,
    left: p.leave_time || state.end_time
  }))
};
```